Eval transcripts, the recorded runs of a Claude-powered app on each eval case, have a blind spot. They reveal what a block of the prompt makes the model do. They do not reveal what that block prevents, or what it enables without any visible action. For that reason, a proposal to remove a block during hill-climbing (iterative improvement against a fixed eval) should name the cases expected to regress as well as the cases expected to recover.